**`limit` on List Memory Stores**

`limit` is an optional numeric query parameter (int32) of the Claude API's beta List Memory Stores endpoint, `GET /v1/memory_stores`. It sets the largest number of memory stores that one page of results can hold. The value must be between 1 and 100, and when the parameter is omitted, 20 is used. This request asks for pages of at most 50 stores:

```bash
curl 'https://api.anthropic.com/v1/memory_stores?limit=50' \
    -H 'anthropic-version: 2026-10-21' \
    -H 'anthropic-beta: agent-memory-2026-07-22' \
    -H "Authorization: Bearer $ANTHROPIC_API_KEY"
```